During a live demo of a new activity monitor, a developer at a furniture maker asks Claude a question in Excel, switches windows, refreshes, and sees nothing. He concludes on the spot that Excel conversations are being dropped.

That conclusion is premature. In the Compliance API for Claude Enterprise, new local sessions (those on users' machines, Claude for Microsoft 365 included) and new messages reach the results after a short processing delay, typically within minutes. A session that is absent right after it starts is not necessarily uncaptured.

The monitor should avoid raising a "missing" flag on the first empty check. Querying `GET /v1/compliance/apps/sessions/local` again a few minutes later gives a sounder answer, and the same patience applies when the latest messages have not yet appeared in an existing transcript.